**Side by side: inference hooks, OpenTelemetry logging, and the Claude Compliance API**

All three features touch what people do in Claude, but each moves data in a different direction.

| | Inference hooks | OpenTelemetry logging | Compliance API |
| --- | --- | --- | --- |
| Timing | Before inference | As activity occurs | After the fact, on request |
| Flow | Each governed prompt is sent to your AI security server | Events stream to a collector that you run | You retrieve what Anthropic has retained |
| Characteristic result | A prompt can be denied in real time | Per-event telemetry with token, cost, and host metadata | Records, including per-session transcripts |

**Reading the first column.** Inference hooks act inline. The organization's AI security server sees a governed prompt before inference and is able to deny it. The Compliance API plays a retrieval role, fetching records afterward. What it returns is richer than what hooks provide: organization settings and full non-text files are two examples.

**Reading the second column.** "OpenTelemetry logging" here means Cowork's OpenTelemetry logging and Claude Code monitoring. Both push events out to your own collector while activity is happening. Transcripts from the Compliance API come from Anthropic when you ask for them.

**Where the last two columns overlap.** Prompts and responses can be captured by OpenTelemetry logging too. For the content of Cowork and Claude Code sessions, however, Anthropic recommends the Compliance API. Its session endpoints serve Claude Enterprise data only.

**Applying the table.** A team that wants to deny a prompt looks at inference hooks. One that wants token and cost metadata arriving live runs a collector. One that wants to read what was said in a Claude Code session requests the transcript from the Compliance API.